An engineer building an internal admin dashboard wants to show a clear message whenever a forced logout is refused, so she needs the full list of refusals. For Sign Out User (`POST /v1/organizations/users/{user_id}/sign_out`), the Claude platform's beta organization Users API documents six error codes, split across two HTTP statuses.

Two come with HTTP status 400:

- `cannot_sign_out_primary_owner`
- `cannot_sign_out_self`

Four come with HTTP status 403:

- `cannot_sign_out_managed_member`
- `cannot_sign_out_membership_admin`
- `cannot_sign_out_owner`
- `cannot_sign_out_privileged_member`

Since several codes share each status, the status alone does not tell her which case occurred. Her dashboard can read the `error_code` value to choose the message. The two owner cases, for example, differ in both code and status: the primary owner gives 400, while an owner gives 403.